**Q: My friend gets a "Save for next time" checkbox when Claude asks her to sign in to a site. I never see it. Is something broken?**

There are a few possible causes. The site may be one that can't be saved, in which case Claude doesn't show the option. The feature may also not have reached your account yet, because saved logins are in beta and rolling out gradually on Pro, Max, and Ultra plans in the US. Your software matters too: some browsers and older apps can't use passkeys for this, so try updating, or use Claude on the web. Saved logins don't work in Claude for Android, Claude for Windows, or Claude in Chrome yet, and they're available only while you're in the US.